**Finding the real error when the Claude Code Windows install script stops**

To install Claude Code on Windows, the install script gets a version number, a manifest and the binary from `downloads.claude.ai`. When one of those steps stops it, the underlying error shows up in a shell-dependent place: CMD prints it in a `curl` line above the failure message, while PowerShell puts it after the message's first colon. The failure message itself reads `Failed to get latest version`, `Failed to get manifest` or `Failed to download binary`, matching the step that failed.